Who replies to a custom tool call that was refused before your code ever saw it? In Claude Managed Agents the server does. A client reading the session stream, opened in the TypeScript SDK with `client.beta.sessions.events.stream(session.id)`, still receives the `agent.custom_tool_use` event for that call. The right reaction is to take no action: leave the tool unexecuted, and send no `user.custom_tool_result` for the event's ID. You recognize such a call by its `evaluated_permission` field, which is deny where other calls have `"allow"` or `"ask"`.